# Code review: a Python service migrating from Claude Fable 5 to Claude Fable 5.2

The pull request changes the Messages API settings of an order-support bot to these values:

```python
model = "claude-fable-5-2"  # was "claude-fable-5"
tool_choice = {"type": "tool", "name": "lookup_order"}
```

Its description adds: "We still raise `output_config.effort` between requests on hard turns. We don't inspect `stop_reason`."

**Comment 1, model ID.** The new name is right. Before merging, check rate limits, because Claude Fable 5.2 has a separate one and doesn't share the limit that covers Claude Fable 5.1 and Claude Fable 5.

**Comment 2, `tool_choice` (blocking).** Claude Fable 5.2 answers forced tool choice with a 400 error, whether the type is `tool` or `any`. Use this:

```python
tool_choice = {"type": "auto"}
```

Then name `lookup_order` in an explicit instruction and mark the tool `strict: true`. A `user`-turn instruction is the normal placement. Since this bot requires the lookup, put it in a mid-conversation `role: "system"` message if the platform supports one. JSON outputs are the replacement when a tool was forced purely to get structured JSON. Organizations with customer-managed encryption keys have neither `strict` nor JSON outputs on this model.

**Comment 3, effort.** Effort sets how deeply Claude Fable 5.2 thinks. To vary it mid-conversation and keep prompt cache hits, send a per-message effort `role: "system"` message in place of editing `output_config.effort`. The feature is in beta and depends on platform support.

**Comment 4, refusals.** Add a branch for `stop_reason: "refusal"` that reads `stop_details.category`. Also consider `fallbacks: "default"`, a beta option on the Claude API and Claude Models on Google Cloud (Anthropic managed).